Later agents in the Clinical Trial Forecast skill search trial cards, and that is the stated reason each card should be dense with numbers. The space for those numbers is small, since a card is held to a maximum of 250 words. Claude returns the card as the output `card_markdown`, following the instructions in the skill's `trial_checklist_condense` prompt in the anthropics/life-sciences repository.